Calling `POST /v1/organizations/users/{user_id}/sign_out` in the Admin API ends one Claude Enterprise member's sign-ins on every browser and device, and the person stays in the organization. The endpoint is in beta and requires an Enterprise Admin API key with the `write:members` scope. Its intended uses are a lost or stolen device, a security incident, and an account investigation before a removal decision. The effect extends beyond the organization that sent the request: the person's sessions in other organizations and on an individual plan end as well.